**Rewriting part of a Claude Code prompt with vim keys**

A single mistyped letter in a Claude Code prompt can be fixed in vim NORMAL mode by placing the cursor on it and pressing `r` followed by the right character, for example `ra`. When that one character should give way to newly typed text, `s` removes it and switches to INSERT mode; emptying the entire line and switching to INSERT mode is `S`. Changing a word is `cw`, changing to the end of a word is `ce`, and changing backward is `cb`. For the line, use `cc`; for cursor to line end, use `C`.